# Installation preferences for directory plugins in Claude Desktop on 3P

Claude Desktop on 3P loads plugins from a system-wide folder named `org-plugins/`. Administrators use this folder when devices can't reach a git server or an HTTPS file host; most deployments use a plugin marketplace instead. Every subdirectory of the folder holds one plugin, described by a manifest at `.claude-plugin/plugin.json`.

Copying a plugin into `org-plugins/` does not, by default, install it for anyone. Whether it installs on its own is decided by a single manifest field, `installationPreference`, and setting that field is how an administrator gets a plugin installed automatically for every user. The field accepts three values.

**`"available"`** is the default, so a manifest that omits the field behaves this way. Nothing installs automatically. After Claude Desktop is relaunched, the plugin is listed on the **Plugins** page, and each user installs it themselves.

**`"auto_install"`** puts the plugin in place without any action from the user. The user can still uninstall it, and that choice lasts: once uninstalled, the plugin stays uninstalled.

**`"required"`** also installs the plugin automatically, and it hides the **Uninstall** option. Should a user's copy be removed anyway, Claude Desktop reinstalls the plugin at the next sync. A sync happens at launch or when a session starts.

Plugins from this directory are available in the Claude tab. Code sessions don't load their skills, commands, sub-agents, or hooks, so a plugin that must reach Code sessions needs a marketplace.